Reading the first content block of a Claude Messages API response and treating it as the search tool call is unreliable, since the call can sit later in the list. Handling code in the Python SDK should check each block's `type` and provide a fallback for the case with no match. The type value to look for is `tool_use`.

```python
tool_use = next((block for block in response.content if block.type == "tool_use"), None)
```